**Lab: predict the script behind the regional sales example**

Anthropic's Python quick start for programmatic tool calling sends claude-opus-5-6 a request with `max_tokens=4096` and this prompt: "Query sales data for the West, East, and Central regions, then tell me which region had the highest revenue". The request includes the code execution tool (`code_execution_20260120`) and a `query_database` tool that allows the code execution caller. That tool requires one string input, `sql`, and its description says it returns a list of rows as JSON objects. Claude's code queries the database several times and aggregates the results.

*Exercise.* Write container code that fetches all three regions at once.

*One possible answer*, with placeholder SQL:

```python
import asyncio, json

regions = ["West", "East", "Central"]
texts = await asyncio.gather(
    *[query_database({"sql": "<sql for " + r + ">"}) for r in regions]
)
data = {r: json.loads(t) for r, t in zip(regions, texts)}
```

*Grading notes.*

1. `query_database` is an async function in the container, so the code must await it. Top-level `await` works, and `asyncio.gather` runs the three queries in parallel.
2. The argument is a single dict. An answer that passes the SQL string alone does not match the function's shape.
3. Each call returns a string holding the `tool_result` text, which is why `json.loads` is needed before the rows can be summed.

*Extension.* Rewrite the answer as a loop that calls the tool serially and issues a follow-up query when a region returns no rows. Programmatic tool calling supports loops, decisions based on intermediate results, and preprocessing or post-processing in the same script.